**Claude Code access on new Claude Enterprise contracts**

An organization signing a new Claude Enterprise contract doesn't choose which members get Claude Code by seat type. It gets one type, the Enterprise seat, and Claude Code access for all members comes with it. (HIPAA-ready Enterprise organizations fall outside this model and are provisioned with two separate seat types.) The earlier arrangement split members across two options that are now legacy and closed to new contracts, named Chat and Chat + Claude Code.